Priya builds a note-taking bot for a tutoring company. It joins video lessons without trouble but receives none of the underlying audio or video, and she wants to know what standing it needs in the call.

What she is after is raw data access in the Zoom Meeting SDK on Linux. The Linux reference of the Meeting SDK skill in the partner-built Zoom plugin (GitHub repository anthropics/knowledge-work-plugins) says that raw data access requires one of four things:

1. Host status
2. Co-host status
3. Recording permission from the host
4. A recording token (`app_privilege_token`)

Any single one is enough. Priya's bot joins as an ordinary participant, so it meets none of them yet. The tutor who hosts could grant it recording permission, or the bot could join with the token, which is a field of the `JoinParam4WithoutLogin` structure.